A stage-lighting rental company wants its internal chat bot to be notified of organization events instead of polling for them. The developer already knows how to get admin rights in his terminal and assumes the same login will serve for setting up the notifications.

On Claude Platform, organization webhooks are an exception to that routine. The standard way to obtain an Admin API access token with the `ant` CLI is this sign-in, followed by exporting the token into `ANTHROPIC_AUTH_TOKEN`:

```bash
ant auth login --profile admin --admin
```

It yields a token with the `org:admin` scope for work such as managing members, invites, workspaces and service accounts. For organization webhooks, the sign-in is done another way, through a procedure of its own. Before starting the webhook work, he should follow the sign-in steps written for organization webhooks rather than reuse the command above.